**Q: I've paid estimates for years and always figured that matching last year's tax bill keeps anyone clear of underpayment penalties. Does the small-business plugin's tax skill say the same?**

Not for everyone. The safe harbor rule is the minimum that total estimated payments must reach to avoid underpayment penalties. As the tax-season-organizer skill's reference in Anthropic's small-business plugin gives it for the 2025 tax year, payments must be at least the lesser of two amounts:

- 100% of prior-year tax liability, or 110% if prior-year AGI (adjusted gross income) exceeded USD 150,000
- 90% of current-year tax liability

Above that AGI threshold, the prior-year test rises to 110%, so matching last year's bill doesn't meet it. The reference says its figures are for 2025 and should be checked against the year in question.